**Shaping the agent's tools and instructions in a Claude Code eval case**

To take built-in tools away from one plugin eval case, write their exact names, such as `[Agent, TaskStop]`, in `disallowed_tools`. To add instructions at the end of the child session's system prompt, put the text in `append_system_prompt`. Declaring which tools the case wants, for example `[Read, Glob, Grep, Skill]`, is done with `allowed_tools`, which starts out empty. That list has a ceiling: tools outside the read-only set are available only when `claude plugin eval` is passed `--allow-tools` for that run. This applies to Claude Code v2.1.269 or later.